Rafael's logistics agent has dozens of custom tools. He wants the shipment tracker fully visible to the model from the first turn, and he wants the rarely used tools to carry a short line saying what they can do.

The optional fifth argument of `tool()` in the TypeScript Agent SDK, called `extras`, covers both wishes through three fields:

- `annotations` passes MCP behavioral hints to clients.
- `searchHint` is a one-line capability phrase shown in the deferred-tool list when tool search is active. Tool search defers tools, holding their full schemas out of the initial prompt.
- `alwaysLoad: true` keeps the tool's full schema in the initial prompt instead of deferring it.

For the tracker, Rafael passes `{ alwaysLoad: true, annotations: { readOnlyHint: true } }` as `extras`. For an occasional customs tool, he passes `{ searchHint: "Look up customs codes for a parcel" }`.